**When Claude asks whether a server needs its exact port**

A question from Claude about whether a preview server must have its exact port, followed by the answer being written to `launch.json`, belongs to Claude Desktop versions earlier than v2.37337.0. Those versions asked it in the Code tab when the preferred port was already taken, rather than moving the server to the next free port. The question came up when the server's entry in `.claude/launch.json` didn't set `autoPort`, the boolean that decides how port conflicts are handled.